**Does `block_binding` work with any thinking setting? We run Claude Sonnet 5.5 and Claude Haiku 5.5.**

On those two models it has a restriction: `block_binding` works only together with `thinking: {"type": "adaptive"}`. The field holds `prefix_mismatch_behavior` (beta header `thinking-binding-controls-2026-08-01`), which decides what happens to returned thinking that no longer matches its conversation.

If you use another thinking setting on Claude Sonnet 5.5 or Claude Haiku 5.5, two routes remain for turns kept after compaction. You can satisfy every condition: each compaction request runs on a model with preserved thinking, the kept turns come right after the summarized messages and are unedited, and `system` and `tools` stay the same. Or you can take the `thinking` and `redacted_thinking` blocks out of the kept turns before sending them.